Calling `$client->beta->vaults->credentials->update` in PHP writes new tokens onto a credential that already exists in a Claude Managed Agents (beta) vault, the store for MCP (Model Context Protocol) server credentials. No new credential has to be created. The `auth` array repeats the `mcp_oauth` type and supplies the new access token, a later expiry and the new refresh token.

```php
$client->beta->vaults->credentials->update(
    $credential->id,
    vaultID: $vault->id,
    auth: [
        'type' => 'mcp_oauth',
        'access_token' => 'xoxp-new-...',
        'expires_at' => '2026-05-15T00:00:00Z',
        'refresh' => ['refresh_token' => 'xoxe-1-new-...'],
    ],
);
```